# Worked example: turning Claude on in one channel of a disabled workspace

A team's Slack workspace stores `enabled: false` for Claude Tag. The team wants Claude in a single support channel, with its own instructions and its sessions running in a chosen environment. One call to the Claude API's beta Set Up Slack Channel endpoint can carry all of this, and it returns the channel with its identifier. The `anthropic-version` and `anthropic-beta` headers are optional.

```
POST /v1/organizations/claude_tag/slack_channels
```

```json
{
  "slack": { "channel_id": "C0456EFGH", "workspace_id": "T0123ABCD" },
  "settings": {
    "enabled": true,
    "environment_id": "env_...",
    "instructions": "Keep answers short and end with a next step."
  }
}
```

The optional `settings` object accepts `enabled`, `environment_id`, `guest_policy`, `instructions`, `model` and `reply_mode`, and is applied the way Update Slack Channel applies it.

With `enabled` set to `true`, Claude is on in this channel despite the workspace's `false`. Null would clear the value.

Replace the `env_...` placeholder with the identifier of an active environment of the organization. A self-hosted runner pool also works, by its `ccpool_` identifier, if it belongs to the organization and every member may use it. The field takes 1 to 64 characters, and null clears it.

The instruction text may reach 8,192 characters after white space at either end is trimmed. It is joined to the text of any broader level, broadest first. Null or blank text clears it.

Should the settings be refused, the call returns the refusal, but the first step stands: the channel is set up, every setting is unset, and `details.slack_channel_id` in the error holds its identifier.